**Q: New model, new quota? I was hoping to run Claude Opus 5.5 and Claude Opus 5.6 side by side and get double the throughput.**

That won't work on the Claude API. Claude Opus 5.6 shares its rate limits with Claude Opus 5.5, so running both doesn't give you a second allowance. Any custom limits that you have are shared in the same way.

One limit is separate: Claude Opus 5.6 has its own ramp limit. That matters on migration day, because a shared rate limit doesn't mean you can shift all your volume at once. If your traffic is heavy, move it from Claude Opus 5.5 to Claude Opus 5.6 gradually.